**Q: I'm catching up after a few weeks away. What did version 2.14.0 of the Anthropic Python SDK bring, especially for Google Cloud?**

Version 2.14.0 of the Anthropic Python SDK (anthropic-sdk-python) was released on 2026-11-24 with three API additions. Two concerned Google-managed data controls: the release added them for Google Cloud projects and, as a separate item, for user profiles. The third was support for compliance review cases, notices and items. If your code needs either kind of Google-managed data control or any of the three compliance review resources, 2.14.0 is the release that introduced them.